**Our team is deciding whether to keep executing custom tools by hand in our Go integration with Claude Managed Agents. Does the SDK have something built in, and is there a catch?**

It does. The Anthropic Go SDK includes a session tool runner, created with `client.Beta.Sessions.Events.NewToolRunner` in the beta namespace. When the agent calls one of your custom tools and the call is allowed, the runner executes it and sends the result back to the session. It also reconnects on its own.

The main catch is the SDK version. Use the latest release, because an older runner can execute a call that was denied. The module installs with:

```bash
go get github.com/anthropics/anthropic-sdk-go/v2
```

You also still need your own event loop next to the runner, since it sends no confirmations and doesn't display the agent's messages.